**A second reviewer with nothing to build**

Ingrid runs a small team and wants someone besides the requester to read code that Claude writes from Slack before it merges. So far she has relied on a pinned message asking people to wait for a colleague, and she has no time to maintain custom tooling.

GitHub's built-in setting to require two approving reviews fits. It is needed because Claude Tag makes Claude the author of the pull requests it opens, so with only one required review, the person who asked for the change can approve and merge it alone.

Ingrid sets the requirement in a branch protection rule or ruleset on each branch that Claude opens pull requests against. The trade-off is that the setting applies to pull requests from people too. She should also turn on dismissing stale approvals when new commits are pushed.